**Q: Our agent works well, but the Claude API bill is climbing fast. Does Anthropic publish a systematic walkthrough for cutting costs, or just scattered tips?**

There is a systematic one. The Claude Cookbook guide "Cost Optimization on the Claude API," published August 9, 2026, covers running agents on frontier models at production cost. It is eval-driven: you build an eval (a test of your product's quality), measure a baseline, and then apply the Claude API's cost levers one at a time. The guide lays out the checklist that Anthropic's Applied AI team runs builders through to bring API spend into line without sacrificing product quality. It comes as a notebook that uses Anthropic's Python SDK, and running all of it live costs about $40 in API credits.